Ravi builds a spoken-dialogue simulator. His quick models sound shallow and his smart model leaves awkward pauses, and he wants to know how another team handled it.

Yoodli, which runs AI sales roleplays on Claude, had the same problem. Anthropic's case study calls the tradeoff between intelligence and latency its hardest technical challenge. Earlier small models didn't meet the bar for realistic conversation, so the team chose Claude Sonnet (no version is given) for stronger conversational intelligence. They then engineered around the delay by optimizing time-to-first-token, the wait before a reply begins, and building fallback strategies to keep voice conversations feeling natural.

Claude Haiku 4.5 resolved the tradeoff. "We're finally able to achieve the right balance of strong conversational intelligence and low latency for real-time practice," said CTO Derek Sessions.